Auto mode, the Claude Code permission mode that checks each tool call with a classifier instead of prompting, was announced on August 7, 2026 as the coming default for Pro, Max, Ultra, and Team plans. Anthropic said that users on those plans who hadn't set a default permission mode would receive an in-product notice, and their new sessions would start in auto mode automatically. Users who had set a different default might see a one-time prompt asking whether they wanted to switch their default to auto mode.